**What does the Claude API send back when Claude's script needs my tool?**

In programmatic tool calling (code execution tool `code_execution_20260120` or later), the API pauses and returns `stop_reason: "tool_use"` with a `container` object holding `id` and `expires_at`. The content includes a `server_tool_use` block named `code_execution`, with Claude's script in `input.code`, and a `tool_use` block for your tool:

```json
{
  "role": "assistant",
  "content": [
    {
      "type": "server_tool_use",
      "id": "srvtoolu_abc123",
      "name": "code_execution",
      "input": {
        "code": "import json\n\nrows = json.loads(await query_database({'sql': '<sql>'}))"
      }
    },
    {
      "type": "tool_use",
      "id": "toolu_def456",
      "name": "query_database",
      "input": { "sql": "<sql>" },
      "caller": {
        "type": "code_execution_20260120",
        "tool_id": "srvtoolu_abc123"
      }
    }
  ],
  "container": {
    "id": "container_xyz789",
    "expires_at": "2026-01-20T14:30:00Z"
  },
  "stop_reason": "tool_use"
}
```

Here `caller.tool_id` points back to the `server_tool_use` block whose script made the call.